**Zoom RTMS meeting scopes**

The RTMS meeting scopes are four permissions that a Zoom app needs for RTMS streams from meetings. According to the RTMS webhooks reference in the partner-built Zoom plugin (anthropics/knowledge-work-plugins), they are added through Features → Scopes → Add Scopes, searching for "rtms":

| Scope | Purpose |
|---|---|
| `meeting:read:meeting_audio` | Access meeting audio |
| `meeting:read:meeting_video` | Access meeting video |
| `meeting:read:meeting_transcript` | Access transcripts |
| `meeting:read:meeting_chat` | Access chat messages |